**Code review question: our research agent checks for `pause_turn` once, continues, then returns whatever comes back. Good enough?**

Not quite, because the continuation can pause too. Any agent loop on the Claude Messages API that uses server tools, such as web search, should handle `pause_turn`, and that includes repeated pauses. The stop reason appears when the server-side sampling loop reaches its iteration limit, 10 by default, and that limit applies to each request. Check `stop_reason` after every response rather than only the first. Without the Resumable Messages beta, each continuation adds the response's `content` unchanged as an `assistant` message, keeps the same `tools`, adds no user message after it, and sends back the container ID if the response includes a `container`. With the beta enabled, use the resumption token.